An automotive parts supplier has absorbed several smaller firms, each with its own GitHub account and hundreds of repositories. An engineer merges everything into one long access list for Claude and receives a `400` with the code `repository_limit_exceeded`.

In the Claude Tag API (beta, Claude Enterprise organizations only), this code has two triggers, and the message tells them apart. One is list length: a Bundle repository list that gains an entry in the update can hold at most 1000 entries. The other is total reach: the Bundle would hold access in more GitHub accounts than a Bundle can, or to more repositories within one account.

Either way, the engineer must send a list that fits the limits. Where Claude should have write access to everything in a GitHub organization, a single `owner/*` entry in `repositories`, the write access list, grants that whole organization.